**We put `"fastMode": true` in our managed settings so everyone's Claude Code would be fast on Google Cloud. Nothing changed. Is that a bug?**

It's expected behavior. On both Google Cloud providers, Agent Platform and Claude Models on Google Cloud (Anthropic managed), Claude Code ignores `"fastMode": true` when it is saved in user, project, local, or managed settings. Moving it from one of those scopes to another won't help.

Fast mode, the faster configuration with a higher cost per token, has two working routes on these providers. In an interactive session, run `/fast` each time. In non-interactive mode, pass a supported model as `--model` and put fast mode in `--settings`. Fable 5.2 supports fast mode on both providers:

```bash
claude -p "Summarize this project" --model claude-fable-5-2 --settings '{"fastMode": true}'
```